Someone chatting in the Claude app with Claude Opus 5, Opus 5.5, Sonnet 5.5, Haiku 5.5, Fable 5.1 or Fable 5.2 may look for a way to switch off thinking, the reasoning Claude does before it answers. The app doesn't allow that for these six models, and where thinking is always on, no toggle for it is shown. What remains adjustable is how much the model thinks, and the control for reducing it is a lower effort level.